# Two templates for interactive Claude Code commands compared

The command-development skill in the plugin-dev plugin (anthropics/claude-plugins-official) offers two templates for slash commands built on AskUserQuestion, the tool that asks the user structured questions while a command runs. One is a basic setup command and the other is a multi-stage workflow. Both have four parts, and both name AskUserQuestion in the `allowed-tools` frontmatter field together with the other tools they need.

| | Basic interactive command | Multi-stage workflow |
|---|---|---|
| Frontmatter | `allowed-tools: AskUserQuestion, Write` | `allowed-tools: AskUserQuestion, Read, Write, Bash` |
| First part | Gather configuration | Ask basic questions |
| Second part | Process the answers | Ask advanced questions, conditionally |
| Third part | Generate a configuration file | Summarize and get confirmation |
| Fourth part | Confirm creation, give next steps | Execute setup |

The templates differ first in where the questions sit. In the basic one, all questioning happens in the opening step, where the command's Markdown writes out each question's header, text, options and any multiSelect setting. The remaining steps act on those answers.

The multi-stage template spreads questions across its first three stages and branches on an earlier reply. Its advanced questions appear only if the user chose the "Advanced" path. On the "Simple" path they are skipped and sensible defaults take their place.

Confirmation also means something different in each. The basic template's last step reports that the configuration file has been created and guides the user onward. The multi-stage template seeks the user's agreement before it acts: it shows the selections, obtains confirmation, and only then runs setup steps from the confirmed configuration.